**Required arguments of `anthropic_beta_rbac_group_member`**

The `anthropic_beta_rbac_group_member` resource, part of the public-beta Anthropic Terraform provider, takes two required arguments, and both are Strings. `rbac_group_id` is the ID of the RBAC (role-based access control) Group, and `user_id` is the ID of the User. Neither value can be updated in place. Changing either of them replaces the resource, which means that Terraform destroys it and then re-creates it.

```terraform
resource "anthropic_beta_rbac_group_member" "example_beta_rbac_group_member" {
  rbac_group_id = anthropic_beta_rbac_group.example_beta_rbac_group.id
  user_id       = "user_01WxYzAbCdEfGhJkMnPqRsTu"
}
```